**Where extra document details fit in a cited Claude request**

A retrieval pipeline often stores details about each passage, such as a revision number, a team name or a category. Packing all of them into a document's name works poorly in the Claude API, because the `title` field has a length limit. These details can instead be written as ordinary text, or serialized into a JSON string, and placed in the `context` field of the `document` block. The model receives whatever is stored there, but citations cannot point to it, and the same restriction applies to `title`.